**Q: I listed all our user profiles through the Claude API and `tiers` is an empty object on each one. So none of my customers has a Cyber Verification Program tier, right?**

You can't conclude that from a list. A response reports either every tier in `programs.cyber.tiers` or none of them. The list of user profiles does not report them and gives this:

```json
"tiers": {}
```

The empty map does not mean that the tiers are inactive. Retrieving a profile normally does report them, and then every tier has a key whether or not it applies: `a` (Specialized Access), `b` (Red Team Access) and `c` (Defense Access), each with a `status`. Retrieve each profile whose tiers you need. The `programs` field is present when the request sends no user-profiles beta header.